**The modular Retriever design**

The modular `Retriever` design in Claude Academy's Building with the Claude API course places each search method of a retrieval-augmented generation (RAG) pipeline in its own Python class, such as `VectorIndex` for semantic search and `BM25Index` for lexical search. This arrangement keeps every search implementation focused and testable. The `Retriever` class wraps the indexes behind a unified interface, which provides a clean way to combine their strengths in the final system.